`poll(WorkPollParams)` is a method of `client.beta().environments().work()`, the beta resource for self-hosted work in the Anthropic Rust SDK. It calls `GET /v1/environments/{environment_id}/work/poll`. Awaiting it returns `Option<BetaSelfHostedWork>`, so the result is either `Some` with a work item or `None`, and the calling code must handle the `None` case.

```rust
// params is a WorkPollParams
client.beta().environments().work().poll(params).await // Option<BetaSelfHostedWork>
```